**Reaching software that has no other way in**

Some software gives an agent no other means of access. That is the situation for which a developer building on Anthropic's Messages API should reserve the Anthropic-provided tool called computer use. Before adding it, the question to ask is whether any other way into the software exists. A yes means the other way is the one to choose, and a no means computer use is the tool that suits the case.